**I'm moving our Idira SWA workload from spiffe-helper to fetching the token in code. The Anthropic federation rule carries over unchanged, right?**

Not necessarily. With the file-based setup, Idira Secure Workload Access (SWA) identifies spiffe-helper itself, so the Workload Identity Federation rule matches the SPIFFE ID assigned where spiffe-helper runs. A token provider, the function you pass to the Anthropic SDK to fetch the JWT-SVID identity token from the SWA Agent, changes that: the rule has to match your workload's own SPIFFE ID, and the two IDs can differ.

Compare the workload's ID with the rule's `subject_prefix`. If an exchange fails with a `401` `authentication_error` and the **Authentication events** tab in the Claude Console gives `match_subject_prefix` as the reason, check the token's `sub` claim. When `sub` is your workload's SPIFFE ID, update `subject_prefix` to match it.